Testing the tunnel with a tool call is the follow-up check for an MCP server that Claude reaches through an MCP tunnel in Claude Enterprise. It targets the server's tools. The OAuth verification is a different step: you connect the connector in claude.ai, sign in, approve access, and confirm that it shows as connected. Add the tool call when you want the tools checked along with the sign-in.